Four kinds of content are named for `read`, the file-reading tool in the Claude Managed Agents toolset `agent_toolset_20260401`: text, images, PDFs and Jupyter notebooks. The tool takes files from the local filesystem. Content that sits at a URL is a job for another tool in the same toolset, `web_fetch`, while changing files falls to `write` and `edit`.